`@claude review` changed behavior in a July 2026 update to Code Review, Claude's managed GitHub pull request review service. Before that update, commenting it subscribed the pull request to push-triggered reviews. It now starts a single review with no subscription. Anyone who relied on the earlier behavior should comment `@claude review always`, which starts a review and subscribes the pull request to reviews on later pushes.